According to the QuickBooks report traps file in Anthropic's Small Business plugin, a constrained aging call answers "who are the biggest offenders," never "what is the total." A skill that needs a ranked list as well as a true total therefore makes two calls. The first is the constrained call, which supplies names and ranking. The second fetches the balance-sheet A/R (accounts receivable) or A/P (accounts payable) line, which the file describes as always the whole book and always small.